# Code review: summarizing Compliance API activities in Python

This Python function takes one parsed activity from the `data` array returned by `GET /v1/compliance/activities` in the Claude Compliance API and produces a line of text.

```python
def summarize(a):
    t = a.get("type")
    if t == "platform_spend_limit_created":
        return f"Limit of ${a['limit_usd']}"
    if t == "platform_spend_limit_alert_emails_updated":
        return "Added: " + ", ".join(a["alert_emails"])
    if t == "platform_service_account_workspace_member_added":
        return "Joined as " + a["workspace_role"]
    if t == "platform_service_account_workspace_member_updated":
        return "Now " + a["updates"][0]["current_value"]
```

**Unit error.** Despite its name, `limit_usd` on `platform_spend_limit_created` is expressed in USD cents, so the printed amount is 100 times too large. The field is also optional and nullable. The summary should mention `limit_action` too, which says whether reaching this org-level fixed-dollar limit triggers `notify_only` or `notify_and_pause`.

**Wrong label and a missing field.** On `platform_spend_limit_alert_emails_updated`, `alert_emails` is the updated list of addresses, so "Added" misdescribes it. The companion array `alerted_roles`, the updated list of alerted roles, is ignored. Either array may be absent or null.

**Unsafe role access.** The `workspace_role` given to a service account on joining a workspace (for example `workspace_developer`) is optional and nullable, so the concatenation can fail.

**Incomplete change handling.** The `updates` array on the membership update is optional, and each entry has a `type` of `"workspace_role"` or `"unspecified"`. The code should loop over the entries and show `previous_value` beside `current_value`.

```python
def limit_dollars(a):
    cents = a.get("limit_usd")
    return None if cents is None else cents / 100

def role_changes(a):
    return [(u["previous_value"], u["current_value"])
            for u in a.get("updates", [])
            if u["type"] == "workspace_role"]
```